`../../shared/contracts/variant-manifest.md` is a shared contract file in the Claude for Manufacturing plugin, with the path written as the `design-space-explore` skill references it. The skill loads it on emit, meaning when it produces its output. The contract defines the exact shape of the variant manifest that the `trade-study-report` skill consumes. That manifest has one row per CAD variant, holding its ID, parameter values, computed properties, status and document reference.